**Is there a setting in my own Console that clears 402 `linked_organization_spend_limit_reached` for a customer?**

No. In Claude Platform OAuth linked billing (beta), the fixes belong to the customer whose Claude organization you bill, and they need someone with the Admin or Billing role. In the Claude Console, that person can:

- Set or raise the cap for your app under Linked platforms. A cap set there replaces their default cap for all linked platforms.
- Raise the organization's monthly limit under Spend limits.
- Buy credits on the Billing page, which can take some time to apply.

The Claude API response doesn't identify which one applies, so ask them to check all three. Some credits can't pay for these requests, which means that a balance above $0 USD doesn't rule out credits as the cause.